# Worked example: reading tasks and system text from active deployments

A team uses the Anthropic Terraform provider (`anthropics/anthropic`, public beta) and wants to see what its active deployments send to new sessions. The `anthropic_beta_deployments` data source exposes this in `items.initial_events`, the read-only list of events sent to each session immediately after creation.

```hcl
data "anthropic_beta_deployments" "active" {
  status = "active"
}

output "initial_events" {
  value = {
    for d in data.anthropic_beta_deployments.active.items :
    d.id => d.initial_events
  }
}
```

The output maps each deployment's `id` to its events. Every event entry has the same three nested attributes, `system_message`, `user_define_outcome` and `user_message`, and the team inspects the first two.

To learn what the agent has been asked to do, the team reads `user_define_outcome.description`. This string is the task specification, meaning a statement of what the agent should produce.

Next comes `user_define_outcome.max_iterations`, the number of eval→revision cycles before giving up. Suppose one deployment reports 3 and another reports 20. The first value equals the default, and the second is the maximum allowed.

The last check is `system_message.content`, the list of system content blocks to append. No documents or images occur there, because system content is text-only. The wording is two levels down in each block: a `text` attribute contains a `text` string. If the first deployment's first event is a system message, this expression reaches the text of its first block:

```hcl
data.anthropic_beta_deployments.active.items[0].initial_events[0].system_message.content[0].text.text
```